The Canopy build plan in Anthropic's archived riv2025-long-horizon-coding-agent-demo repository closes its list of design references with things the coding agent should stay away from when designing the Canopy project management app. Three are named: purple gradients, "generic rounded everything", and an "AI app" look. This matches the plan's overview, which asks for a professional, polished interface with a distinctive forest-inspired color palette that avoids typical AI-generated aesthetics.